**My plan for `banned` user profiles is to retry every week until the ban lapses. Reasonable?**

Bans don't lapse. On Claude Platform, a ban on a user profile means Anthropic has stopped serving that end customer where the ban applies and doesn't plan to serve them there again. There is no end date to wait for, and the end customer can't clear it.

In API responses, a ban appears in `enforcement_actions` as an entry whose `type` is `ban`, and the profile's `enforcement_status` reads `banned` while that entry is open. You may be thinking of the other kind of enforcement action, a restriction, which limits service until it ends and can carry an end date in `expires_at`.